A private equity associate is asked by her partner to value a company's years beyond the forecast using what similar businesses trade or sell for, without assuming a growth rate that lasts forever.

The dcf-model skill, in the model-builder plugin of Anthropic's anthropics/financial-services GitHub repository, offers Claude the exit multiple method for this. It is the skill's alternative way to compute terminal value, the worth of the business after the last projected year; the perpetuity growth method is the preferred one. The formula multiplies final-year EBITDA (earnings before interest, taxes, depreciation and amortization) by a multiple:

```
Terminal Value = Final Year EBITDA × Exit Multiple
```

The multiple comes from industry comparable trading multiples or from precedent transaction multiples. The skill gives 8-15x EBITDA as the typical range, so the associate can compare her chosen multiple with that span.